The Environments group has the lowest request rate in the Claude Managed Agents (beta) limits: 60 requests per minute per organization, with at most 5 concurrent. The limit covers all operations on Environments, with no separate allowance for create calls. Agents, Sessions and Vaults are handled differently, at 300 requests per minute for create operations and 600 for the rest. Methods such as `client.beta.environments.create`, `list` and `update` in the Python and TypeScript SDKs all count against the same 60.